Before approving a change to how his company uses Claude, a CFO asks one question: if the system picks models for people, will the bill go up or down?

Anthropic reported its own results when it introduced Auto, the Claude Enterprise model router, on December 14, 2026. Auto chooses among Claude Haiku 5.5, Sonnet 5.5 and Opus 5.5 for each chat. In Anthropic's testing it came out roughly cost neutral overall, but results varied from one organization to another. One pattern matters for this CFO: organizations that had previously defaulted to smaller models, such as Sonnet or Haiku, tended to pay slightly more after enabling Auto. If his company currently sets everyone to Sonnet, Anthropic's testing suggests he should plan for a slight increase rather than savings.